**Seeing plan consumption and turning on credits in Claude**

A subscriber who opens Settings > Usage on a Pro, Max, Ultra, Team or seat-based Enterprise plan can see what portion of the Claude plan's limit is already used. Those five plan types also share an option that can be enabled, called usage credits. For Enterprise, this concerns the seat-based form. Usage-based Enterprise organizations work differently, being charged for consumption with no specific usage limits.